**Already running SPIFFE, cloud IAM or Kubernetes?**

Each of these can act as an OIDC identity provider, and having one decides how your stack should authenticate during setup of an MCP tunnel, the Claude Platform research preview for private Model Context Protocol (MCP) servers. Without such a provider, or for a test, manual credentials do the job. With one, the stack can mint short-lived API tokens from it, which is the recommended route: programmatic access through Workload Identity Federation.